**Spot the error: four broken Admin API lines in Python**

Each snippet misuses a call under `client.beta.organization`, the Python accessor for the Admin API that manages an Anthropic organization. Find the fault, then compare.

**1. Changing a member's role.** The draft passes `"user@example.com"` as the first argument of `users.update`. An email address belongs to an invite. Existing members are addressed by user ID, for updates and for removal:

```python
client.beta.organization.invites.create(email="user@example.com", role="developer")
client.beta.organization.users.update("user_...", role="developer")
client.beta.organization.users.remove("user_...")
```

**2. Adding someone to a new workspace.** The draft discards the result of `workspaces.create` and hands `members.add` the name `"Production"`. The call wants the workspace's `id`, found on the returned object:

```python
ws = client.beta.organization.workspaces.create(name="Production")
client.beta.organization.workspaces.members.add(
    ws.id, user_id="user_...", workspace_role="workspace_developer"
)
```

**3. Switching off an API key.** The draft sends only a new `name` and assumes the key is now retired. Renaming and deactivating are separate arguments of one method, and they can travel together:

```python
client.beta.organization.api_keys.update("apikey_...", status="inactive", name="New Key Name")
```

**4. Registering an AWS KMS key.** For a customer-managed encryption key (CMEK), the draft writes `kms_arn` as a top-level argument. The ARN goes inside `provider_config`, next to the provider type, while `display_name` and `geo` are arguments of the call:

```python
key = client.beta.organization.external_keys.create(
    display_name="prod-key", geo="us",
    provider_config={"type": "aws", "kms_arn": "arn:aws:kms:..."},
)
```

Claude Platform on AWS uses a different client for external keys, so this last form does not carry over unchanged.